**Q: My Claude Code settings file still has `subagentStatusLine` in it. I heard it was removed, but I assume leaving the key there won't break loading. Correct?**

Correct. Claude Code 2.1.323 removed the `subagentStatusLine` setting, and settings files that still hold the key load as before. What changed is the effect: the rows that show subagents now always use the default look, whatever the key contains. You don't have to edit the file for it to load, but on 2.1.323 the key no longer alters how subagent rows appear.